A robotics company's chat bot answers questions about which Claude add-ons exist, using a read-only audit key. Engineers now want a new command: paste a Git repository and learn whether its contents are fit to connect as a collection of add-ons.

That check is marketplace validation in the Plugins API for Claude Enterprise organizations, where a marketplace is a container of plugins. It has two endpoints:

```
POST /v1/organizations/plugin_marketplaces/validate_repository
POST /v1/organizations/plugin_marketplaces/validate_archive
```

The bot's present key cannot call them. A key whose only scopes are `read:org_audit` or `read:compliance_org_data` is barred from validation and from every write. Validation needs `read:plugins` or `write:plugins`, and either one is enough. Since the bot never publishes anything, an Enterprise Admin API key with `read:plugins` covers both its lookups and the new command.